**`loadConfig()` started throwing in our startup script**

*TypeScript, `@anthropic-ai/sdk` v1. We call `loadConfig()` with no argument and get an `AnthropicError`. It used to carry on quietly. Someone renamed a profile recently.*

Check `ANTHROPIC_PROFILE`. If that variable names a profile that doesn't exist, v1 treats it as an error, whereas v0 skipped the missing profile.

You can meet the error in two places. A Claude API client that resolves its credential through that variable throws the `AnthropicError` on its first request. `loadConfig()` without an argument follows the client's credential order (`ANTHROPIC_API_KEY`, `ANTHROPIC_AUTH_TOKEN`, `ANTHROPIC_PROFILE`, federation variables, active profile on disk) and throws the same error.

Point the variable at the profile's new name, or unset it.